**Q: In VS Code I'd love to have Claude Code on the right side and keep my file tree on the left. Possible?**

Yes. Claude Code 2.0.56, released December 2, 2025, added support in the VS Code extension for VS Code's secondary sidebar. It allowed Claude Code to be displayed in the right sidebar while the file explorer stayed on the left.

Two conditions came with it. First, you need VS Code 1.97 or later. Second, you have to set the sidebar as the Preferred Location in the config. If Claude Code isn't appearing on the right, check your VS Code version and that Preferred Location value.